**If my de novo binder shows few predicted epitopes, can I have Binder Gauntlet call it "human-like" in the write-up?**

No. The Binder Gauntlet skill in anthropics/life-sciences tells Claude never to describe a de novo sequence as "human-like", and it makes no exception for a favourable scan. According to the skill's developability reference, the immunogenicity levers that can be computed are epitope density and aggregation risk. The decisive assays are in vitro ones, namely MAPPs and donor T-cell assays. A low predicted strong-binder density can be reported as a number beside reference proteins run the same way, but it does not stand in for those lab assays.